**Q: If two scripts fire off mcpdo commands at the same instant, do I end up with two daemons fighting over one socket?**

You get one. The MCP Inspector v2 mcpdo tool starts its background daemon, `mcpdod`, on the first command that needs it, and a lock file named `mcpdod.lock` settles any race. The lock uses `O_EXCL`, so when two daemons start at once, exactly one of them wins.

A leftover lock does not block you permanently either. If the daemon that held the lock is dead, the lock is reclaimed. A daemon that is still alive is never taken over by a newcomer.